**I can read the Claude for commerce code, but I want the reasoning. Is there a write-up of why the agents are shaped this way?**

Yes. The engineering post "A guide to the anatomy of effective commerce agents", at claude.com/blog/the-anatomy-of-effective-commerce-agents, explains how the blueprint's shopping and merchant agents are built and why. Its topics include these design ideas:

- a single agent with skills
- UI components exposed as tools
- safety enforced by the harness
- prompt caching
- memory
- evals

Use the post for the rationale. For the code, setup instructions, and safety documentation, go to the GitHub repository at github.com/anthropics/commerce-agents.